WIF setup, the configuration of Workload Identity Federation for an organization, is done by an organization admin in the Claude Console. WIF lets workloads call the Claude API with short-lived tokens, based on a signed token from an identity provider (the service that states what the workload is). The instructions are organized by provider, so the admin follows the guide that matches the one in use. For GitHub Actions, that guide is "Use WIF with GitHub Actions".